`json()`, `iter_bytes()`, `iter_text()` and `iter_lines()` are available directly on `APIResponse` and `AsyncAPIResponse`, the classes that `.with_raw_response` returns in the `anthropic` Python SDK 1.x. With 0.x, a raw response `r` offered them only through `r.http_response`. That route still works in 1.x, so existing code that uses it needs no rewrite.

```python
# 1.x sync client
r.json()
r.iter_lines()

# 1.x async client
await r.json()
async for chunk in r.iter_bytes():
    ...
```